**Backup-model logic starts returning errors**

A customer-support bot had a backup arrangement in its client code: the Claude SDK's fallback middleware. After the developer turned on the beta feature that lets long replies continue after a pause, every request through that middleware came back with an error.

The two features are incompatible. The fallback middleware returns an error for any request that enables Resumable Messages (beta header `resumption-2026-10-08`), and the SDK's automatic resuming doesn't work with the middleware either. The fix is to remove the middleware from those requests and use server-side fallback where it is available.

One limit remains after the switch. A resumed turn spans several requests, and when the SDK resumes automatically, only the first request of the turn can fall back on the server. The bot's later resuming requests in that same turn have no server-side fallback, so the developer shouldn't count on it partway through a reply.